**Authenticating an iOS app, and authenticating on a cloud platform**

*We're shipping an iPhone app that calls Claude. No CLI on a phone, and it isn't a CI job. What's left? Also, a sister team reaches Claude via their cloud provider. Same credentials for them?*

The Claude API has methods beyond CLI sign-in (`ant auth login`, for your own computer) and Workload Identity Federation (for CI or a server with an identity provider). App Attest is the one meant for an iOS or macOS app, so it matches your case. A Developer API key is another of these methods.

Your sister team is in a different position. Claude accessed through a cloud platform is authenticated with that platform's own credentials, and those take the place of the Claude API methods above.